Zod validation in `betaZodTool` acts as the filter behind the Claude TypeScript SDK's parser for streamed tool input. That parser is tolerant: input with a missing field or a field of the wrong type can come through it. The beta tool runner then compares the parsed input with the tool's Zod schema and does not call `run` when the check fails. With the schema below, an input lacking `location`, or holding a number there, is caught before the tool executes.

```typescript
inputSchema: z.object({
  location: z.string().describe("City and state, e.g., San Francisco, CA"),
}),
```